**`Claude's response exceeded the ... output token maximum`**

Claude Code prints this error when a reply hits the largest number of output tokens the request allowed and is cut off at that point.

```text
API Error: Claude's response exceeded the ... output token maximum. To configure this behavior, set the CLAUDE_CODE_MAX_OUTPUT_TOKENS environment variable.
```

In this form of the message, the limit is configured through `CLAUDE_CODE_MAX_OUTPUT_TOKENS`, and the value of that variable is capped. A different form, which names `a request sent without streaming`, describes a limit that the variable cannot raise.